**Trimming to discriminating cases, and three simpler savings**

Trimming to the discriminating cases is one of four levers for lowering the cost of an eval hill-climb loop on a Claude-powered app. It has three steps: rank cases by their cross-rep variance in the baseline run, keep the top K, and at the end run the full set on both the baseline and the winner to confirm. The other levers are fewer rounds, fewer reps and a cheaper judge model. Offer them when the user hesitates at the estimated total.